**What do I see if I run `/discord:configure` with nothing after it?**

You get a status report. In the Discord plugin for Claude Code, the skill instructs Claude to read both state files in `~/.claude/channels/discord/` and describe them.

From `.env`, it reports whether `DISCORD_BOT_TOKEN` is set, and if so shows the first 6 characters masked. From `access.json`, it reports four things: the direct message (DM) policy with a one-line explanation of what it means; the allowed senders, as a count plus display names or snowflakes (Discord's IDs); the pending pairings, as a count with codes and display names if there are any; and the number of guild channels opted in.